**Handoff memo: checking an inherited eval for a Claude tutoring app on Vertex AI**

You are taking over an eval that scores a multi-turn tutoring assistant built on Claude. An eval has three parts: input examples, a runner that sends each input through the app, and a grader that scores the output. Verify this one before relying on its numbers.

**Apply the health checklist.** It has five areas: task design, harness design, metrics hygiene, grader design, and whether the eval can detect the change you want to measure. For an existing eval, the checklist is the verification you run on it. It also supplies the construction requirements for the runner, grader and case set of a new eval, and it gets one more run before the first full paid pass.

**Compare providers.** The tutoring app reaches Claude through Vertex AI. Other apps use the first-party Anthropic API, Claude Platform on AWS, Amazon Bedrock or Foundry. Every piece of runner code has to use the client class and model-ID format of the provider that the app uses. Judge calls, where a model grades an output, fall under this rule too, so a judge written for the first-party client needs to move to the Vertex AI one.

**Find out what the grader scores.** A conversation can be graded on its final response only, on each assistant turn independently, or on its whole trajectory. The inherited grader scores turns independently, which has a known weakness. Suppose the tutor misreads an algebra problem in turn two, then explains each later step cleanly. Those later turns pass in isolation and are marked "good", although they build on the misreading and the conversation failed. Switch to grading the conversation outcome, the recommended default, unless the eval's owner explicitly wants per-turn scores.